Zero data retention (ZDR) does not cover message threads, the beta Claude Messages API feature that keeps a conversation on the server between turns. What a thread holds is the conversation, the system prompt and the tools. Those contents live in memory under encryption with a server-managed key, and they are never written to durable storage. Deletion happens no more than 1 hour after the thread was last used. Other features that are ZDR eligible can be used as before, since turning on threads does not affect them.